Terraform state, the record of the objects that Terraform manages, can miss an object that the Anthropic Terraform provider was creating. Three events can cause this gap: a server error, a dropped connection, or an interrupted `terraform apply`. After any of them, the object might exist even though state holds no entry for it.